To prevent race conditions when a Zoom access token nears the end of its life, the oauth skill of the partner-built Zoom plugin has the Redis cache drop the token slightly early. For S2S OAuth and Chatbot tokens it makes the call `client.setex('zoom_access_token', expires_in - 10, access_token)`, which stores the token under the key `zoom_access_token`. The `- 10` is the 10-second buffer that this skill, in Anthropic's knowledge-work-plugins repository, places before actual expiration.